In Claude Enterprise, the term "project tag" means a label that your organization attaches to a project in claude.ai. One example is `cost_code` set to `CC-4410`. The feature is in beta. Its job is to classify Claude Enterprise usage and cost under codes that your organization already has, and reports group both figures by project tag. Through the Admin API, your own systems can set the tags.